**Announcements subscription in anthropics/claude-ai-mcp**

The anthropics/claude-ai-mcp repository, the GitHub hub for Model Context Protocol (MCP) integration in Claude.ai, offers an announcements-only way to stay updated, which its README labels "low noise". The procedure starts in the repository's Discussions. There the user selects the Announcements category, goes to any message in the list, and clicks **Subscribe**.